Claude Enterprise organizations are meant for using Claude apps, with claude.ai as an example. Each one holds four kinds of things: members, chats, projects, and files. Setup begins in Organization settings in claude.ai, at claude.ai/admin-settings, and an administrator returns to that same location to manage the organization afterward. Building with the Claude API belongs to a different kind, the Claude Console organization.